Halfway through the night shift, a lathe stops and the only technician on duty has no idea where to start. He has a phone with a few pictures and a fault code on the panel.

The breakdown-diagnosis skill in the Claude for Manufacturing plugin is written for the moment a machine goes down. It has Claude read the sensor window, meaning the readings from the period before the failure. Claude also reads the asset's maintenance history, including the free-text close-out notes that technicians actually wrote on past jobs, along with photos of what the technician can see and the manufacturer's troubleshooting tree. From that evidence it ranks the likely causes.

The result is always a draft that the technician applies. He reads the ranking, and the work on the machine remains his to do.